# How to limit access to self-hosted Claude Managed Agents on Kubernetes

These steps apply when you run the self-hosted Claude Managed Agents server on Kubernetes. They cover the two optional listeners and the credentials inside sandboxes.

## 1. Block stray traffic to the metrics port

The Prometheus metrics endpoint is off until you turn it on, and it asks for no credential. Turned on through the server Helm chart, it listens on port 9464 of every server pod. Anything with a route to a pod's address can then reach it. Add a NetworkPolicy that blocks the traffic you don't want on that port.

## 2. Let only the egress gateway reach port 8410

The egress gateway is an optional proxy that sits between your sandboxes and the internet. The server's listener for it is off by default. When on, its default address is port 8410 on every interface, and it asks for the gateway's key.

Restrict the network path as well, because this listener speaks plain HTTP and its answers carry stored credential values. The server Helm chart lets only the gateway reach it, as the Docker Compose stack does. If you run the server another way, such as with manifests of your own, add the same restriction yourself.

## 3. Keep the environment key out of sandboxes

Roles limit only the requests that callers make with their own tokens. Code that an agent runs can call the server with any credential in its sandbox. An environment key is a credential that can read events and post tool results in every session in its environment. Give each session a sandbox of its own and leave the environment key outside it. Anthropic's Kubernetes deployment stack and its get-started stack both work this way, so preserve that arrangement in a custom setup.